**I'm new to Claude Code and opened a background session from agent view. Now my screen reader can't reach my earlier terminal output, and I feel stuck. How do I get out?**

Attaching to a background session, from agent view or with `claude attach`, puts Claude Code in the terminal's alternate screen. That screen has no native scrollback, even in screen reader mode. The key that gets you out depends on what has focus:

- **At the prompt:** make sure the prompt is empty, then press Left Arrow.
- **In a dialog:** press Ctrl+Z.

So if you have typed something at the prompt, clear it before you press Left Arrow.